Gustavo wants to hand-write a color scheme for the Claude Desktop app's Code tab, starting from three shades he likes. `makeColors` fits: it is a function for Claude Code mods that builds a theme from a few hex colors. Colors mods require Claude Code v2.1.324 or later in the Code tab.

The function comes in two files that Claude can copy from its plugin-authoring skill. For a mod named `paper`, Gustavo starts a local session in the Code tab and enters:

```text
copy make-colors.js and make-colors.d.ts from your plugin-authoring skill into ~/.claude/skills/paper/hooks/
```

Before writing any code, he checks that both `make-colors.js` and `make-colors.d.ts` are in `~/.claude/skills/paper/hooks/`. His `register.js`, saved in the same directory, then imports the function:

```javascript
import { makeColors } from './make-colors.js'
```